**When the supervisor keeps a session's process running**

The supervisor, the Claude Code service that hosts background sessions for agent view (research preview), leaves a session's process running in three situations: the session is working, it is paused on a permission prompt or another dialog, or it is attached. "Working" includes a running subagent, workflow, monitor or MCP task. A pending session-scoped scheduled task, such as a `/loop` wakeup, counts as working too.